Rule 1 of datapack-builder, a skill in Anthropic's Investment Banking plugin for building Excel data packs, covers financial data, meaning anything that measures money. Such data takes currency format with a $ sign. The trigger words include Revenue, Sales, Income, EBITDA, Profit, Loss, Cost, Expense, Cash, Debt, Assets, Liabilities, Equity and Capex. Two number formats are specified:

```
$#,##0.0   for millions
$#,##0     for thousands
```

Negative amounts are written as $(123.0), and the form -$123 is ruled out.